**Q: I already chat with Claude most days. What would AI Fluency for Scientists teach me that I can't do now?**

The Claude Academy course AI Fluency for Scientists (beta) names three abilities you should have by the end:

- **Getting help with sensitive data without sharing it.** You learn to get assistance with an analysis while the data itself is not handed over.
- **Asking for answers you can check.** You learn to request responses in which the code, the assumptions and the sources are shown.
- **Handing off a whole workflow.** You learn to delegate an entire process and then test whether the result can be trusted.

If your daily use is directing Claude one message at a time, the third item is likely the biggest change.